**Hyphen or underscore: `google_cloud` vs `google-cloud`**

*I maintain install scripts for Python and Rust. Can one variable hold the option name that turns on Claude Models on Google Cloud (Anthropic managed) in both?*

Use two, because the spellings differ. Both languages enable the beta client as an option of the main `anthropic` package, but Python's extra has an underscore and Rust's feature has a hyphen:

```bash
pip install -U "anthropic[google_cloud]"
cargo add anthropic --features google-cloud
```

Python then constructs the client like this:

```python
from anthropic import AnthropicGoogleCloud

client = AnthropicGoogleCloud()
```

Rust uses a module path, where the underscore comes back:

```rust
let client = anthropic::platforms::google_cloud::Client::from_env()?;
```

So in Rust the hyphen appears in the `cargo add` command, and the code spells the module `google_cloud`.